**Q: I get generation speed by dividing output tokens by how long the whole trial took. I assumed that's the standard way to do it?**

The audit checklist in Anthropic's eval-audit-and-sweep skill treats that as a mistake. It says output-tokens-per-second (OTPS) should be output tokens divided by (TTLT − TTFT) for the successful attempt, where TTLT is time-to-last-token and TTFT is time-to-first-token. That interval covers the decode phase only. Total wall-clock time also contains prefill, retries and queueing, so dividing by it conflates throughput with everything else. The checklist adds that such a figure will systematically penalise whichever arm of the comparison, meaning whichever configuration, happened to hit more transient errors.